A designer is filling in a dropdown titled "Run with" and needs text for the option that uses Claude. The menu is not labeled "Agents", so the condition for the one-word entry does not hold, and the preferred dropdown wording fits: "Claude Agent". Had the menu been labeled "Agents", the shorter "Claude" would have been permitted as well. Both options come from the branding guidelines that Anthropic sets for partners integrating Claude Managed Agents, a Claude Platform feature in beta.